Gathering and synthesizing information across sources, exploring datasets, handling repetitive business processes, watching systems and responding to issues, and creating and refining content are the jobs of research, data analysis, workflow automation, monitoring and observability, and content generation agents respectively. The cookbook README in anthropics/claude-cookbooks reports that developers took up these non-coding uses following the release, together with its GitHub integration, of the Claude Agent SDK.